Customer behavior, as opposed to customer opinion, shows up in Shopify orders, fulfillment times and refunds, and that is how the review-reputation skill in Anthropic's Small Business plugin treats them, with guidance kept in `churn-signals.md`. A record of who bought what and when, plus patterns in fulfillment and refunds, comes from a storefront connection. Disputes and refunds come through a payments connector instead, while tickets and feedback come through a CRM.